`tasks/update` is the method a Model Context Protocol (MCP) client uses to answer a task's input request in SEP-2663, the Tasks Extension proposal created 2026-04-27 (Final, a historical record of the accepted design). In the example flow, the server asked for input under the key `"name"` in `inputRequests`, and the client replies under that same key in `inputResponses`:

```json
{
  "jsonrpc": "2.0",
  "id": 6,
  "method": "tasks/update",
  "params": {
    "taskId": "<taskId>",
    "inputResponses": {
      "name": { "action": "accept", "content": { "input": "Luca" } }
    }
  }
}
```